Players of a live trivia site stream hints from Claude Opus 4.6 with adaptive thinking on. The front end throws away the reasoning summary that arrives first, so players wait through text that they never see.

Setting `thinking.display` to `"omitted"` in the Messages API stops that text at its origin. Opus 4.6 defaults to `"summarized"`, so the value has to be sent:

```json
{
  "model": "claude-opus-4-6",
  "thinking": {"type": "adaptive", "display": "omitted"}
}
```

Both kinds of thinking block, reasoning blocks and progress update blocks, come back empty. A stream sends no thinking text, so the answer starts sooner. No beta header is needed. Claude still generates the same output and the bill is unchanged, because `display` controls only the text that the blocks hold.